Retained data is not erased when you end Anthropic's access to a Claude Enterprise Frontier Safeguards (EFS) bucket; it stays until you delete it. The S3 bucket, its KMS key and its lifecycle rules also remain, so transcripts and review files go on expiring. Only the seven IAM roles and their policies are removed, and a later `terraform apply` with unchanged values brings them back. After reading "Stop using your bucket" in the documentation, run `terraform destroy` in the original region with the original variables (`user_profile_id` included, if it was passed) and the arguments `"-target=aws_iam_role.anthropic"` and `"-target=aws_iam_role.transcripts_and_review"`.